`ip_allowlist_busy` is the error code that Replace IP Allowlist (POST `/v1/organizations/ip_allowlist`), part of the Claude API's beta IP Allowlist API, returns with HTTP status 409 when other changes to the organization were in progress. The request saved nothing. Anthropic's API reference gives the remedy in three words: "Repeat the request." The endpoint normally replaces the organization's IP allowlist with a new list in one atomic write.